Turning traffic and conversion data into AI-powered insights, putting reports on an automatic schedule, and producing flat aggregate reports are three reporting jobs that a Eulerian Technologies user can hand to Claude. Queries are not limited to one kind of data: real-time and batch analytics are both reachable, by any dimension or metric. The Claude marketplace listing for the Eulerian Marketing Platform MCP groups these abilities under its analytics and reporting heading.